**When outreach emails are long, stiff and identical**

A managing director reviews her team's messages to company owners and finds the same five formal paragraphs in each, with only the name swapped. She wants a clear standard for length and tone.

The `deal-sourcing` skill, part of the private-equity plugin in Anthropic's anthropics/financial-services repository, sets three rules for founder outreach emails and gives reasons for two of them.

- **Length:** 4-6 sentences at most, because founders are busy.
- **Tone:** professional but warm, and not overly formal. The skill says that founders respond better to genuine, concise outreach.
- **Personalization:** each email should reference the company's specific product, recent news or market position. The skill's instruction is "Never use generic templates".

Under these rules, the team's swapped-name message would be replaced by a short note for each founder that mentions something true of that company in particular.